# How to set up the Claude Cookbook RAG notebook in Python

The Claude Cookbook guide "Retrieval augmented generation", published July 2, 2024, builds a retrieval augmented generation (RAG) system, which lets Claude answer domain-specific questions from a knowledge base. Setup takes three steps.

**1. Install the libraries.** The `anthropic` package talks to Claude, `voyageai` generates embeddings, and the rest handle data manipulation and visualization.

```python
%pip install anthropic
%pip install voyageai
%pip install pandas
%pip install numpy
%pip install matplotlib
%pip install seaborn
%pip install -U scikit-learn
```

These commands name no versions. In the recorded setup run, the environment was Python 3.11, and pip reported pandas 2.0.3, numpy 1.24.4, matplotlib 3.7.2, seaborn 0.12.2 and scikit-learn 1.5.1 as already installed.

**2. Store two API keys.** One key comes from Anthropic and the other from Voyage AI. Both go into environment variables, and each quoted placeholder must be replaced with the real key.

```python
import os

os.environ["VOYAGE_API_KEY"] = "VOYAGE KEY HERE"
os.environ["ANTHROPIC_API_KEY"] = "ANTHROPIC KEY HERE"
```

**3. Create the Claude client.** The Anthropic Python SDK client is constructed after the keys are in place.

```python
import os
import anthropic

client = anthropic.Anthropic(
    # This is the default and can be omitted
    api_key=os.getenv("ANTHROPIC_API_KEY"),
)
```

Passing `api_key` here only spells out what the client does anyway. Reading the key from `ANTHROPIC_API_KEY` is the default, so the argument can be dropped once step 2 has run.

Running the notebook's later evaluations in full can take a while and may hit rate limits, depending on the account's usage tier.